# Worked Example: Interpreting a Project Document Response from the Claude Compliance API

A developer wants to know what a certain project document says, what it is called and when it was created. The Compliance API in the Claude API answers all three questions with "Get project document content", the endpoint `GET /v1/compliance/apps/projects/documents/{document_id}`, which returns the details of a single project document along with its text. The call returns status 200 and this body:

```json
{
  "id": "claude_proj_doc_01Qr8StUvWxYzAbCdEfGhJjK",
  "content": "# Design notes\n\n- Item one\n- Item two\n",
  "created_at": "2025-03-12T18:22:41.123456Z",
  "filename": "design-notes.txt",
  "user": {
    "id": "user_01WxYzAbCdEfGhJkMnPqRsTu",
    "email_address": "jane.doe@example.com"
  }
}
```

**What does it say?** The answer is in `content`, a string with the document's text. Once the JSON is parsed, each `\n` becomes a line break, and the text reads:

```
# Design notes

- Item one
- Item two
```

**What is it called?** The `filename` string gives the document's filename, here `design-notes.txt`.

**When was it created?** The creation timestamp is `created_at`, a string in date-time format. The value `2025-03-12T18:22:41.123456Z` places this document's creation on March 12, 2025.

**Which document is this?** The top-level `id` holds the project document's identifier as a tagged ID, meaning an ID with a prefix for its type. Here it is `claude_proj_doc_01Qr8StUvWxYzAbCdEfGhJjK`. A developer who records results from several calls can store this `id` beside the filename, timestamp and text, so that each saved record points back to the document it came from.